How many credentials does a search tool need to cover employees' chats, uploaded files, laptop sessions and cloud sessions? A developer at a furniture manufacturer on Claude Enterprise budgeted for four, plus one for the company's API-key-based quoting service.

With the Compliance API, a single Compliance Access Key carrying `read:compliance_user_data` does the first four jobs. It retrieves message bodies and file contents through the chat, message and file endpoints, and session transcripts through the local session endpoints (users' machines) and the remote session endpoints (the cloud). The primary owner or an organization owner creates that key in claude.ai.

The quoting service stays out of reach. These endpoints serve Claude Enterprise content only. Claude Console workloads and Claude API workloads authenticated with an API key expose no prompt text or model responses through the Compliance API, apart from a flagged message that the Safety Cases API returns.